**`Can't move to the background. This session isn't fully saved to disk`**

This Claude Code error blocks a session from moving to the background because its transcript has not been completely written to disk. Recovery takes four steps, in this order:

1. Run `/export` to keep a copy of the conversation.
2. Fix the failing transcript writes.
3. Run `/compact` to save a summary of the conversation.
4. Move the session to the background.

The two commands do different jobs: `/export` preserves a copy, while `/compact` saves a summary.